**The Claude GitHub App and marketplace sync**

The Claude GitHub App must be installed in a GitHub repository before that repository can be connected as an organization plugin marketplace on Claude's Team or Enterprise plan. Two credentials are involved. The personal GitHub token of the person connecting is checked first to confirm access. The sync itself then runs with the GitHub App installation token rather than the personal one.